`result.CustomID` is the value a Go program reads to learn which request a Claude Message Batches API result answers. The Batches API processes many Messages API requests asynchronously and returns their results in any order. Each `anthropic.MessageBatchNewParamsRequest` therefore gets a `CustomID`, such as `"request-1"`, when the batch is built, and the same string comes back on the matching result. Indexing results by position is a bug.

```go
seen := map[string]bool{}
for stream.Next() {
    result := stream.Current()
    seen[result.CustomID] = true
}
```

Here `stream` is the value returned by `client.Messages.Batches.ResultsStreaming` in the Go SDK.